Marcus, a demand generation manager, has just spent a session correcting a report in Claude Cowork: his definition of a qualified lead, his slide order, his preferred summary style. His plan was to paste those notes in again next week.

He can save them in a skill instead. A plugin skill such as /performance-report, from the Marketing plugin, is a starting point that users can customize with their own practices and expertise. Users can also save completed work as a skill of their own. This prompt covers both routes:

```
Make what we've done in this task so far into a skill, or edit the /performance-report skill with my feedback.
```

After a few minutes of conversation with Cowork, the skill runs with Marcus's standards from then on.